**Swapping an expired secret leaves a shipping agent stranded**

A shipping tracker's agent depends on a carrier token. When the token expires, sandbox code deletes the stored secret and creates a new one. The delete goes through, the create fails, and the agent has nothing to use.

This is a known pitfall in Claude Managed Agents (beta, header `managed-agents-2026-04-01`). From a `limited` cloud sandbox, a key from the session's organization can archive or delete a vault or vault credential without hitting the sandbox errors. After that call, the credential can't be used again; for a vault, the same holds for each credential inside it. Creating the replacement can fail with any key.

The developer should make both calls, the removal and the creation, from their own machine, CI or servers, and take the swap out of the sandbox entirely.